**Listing what a brand skill covers**

The list "color tokens, typography, spacing, and voice" in a Claude Cowork prompt sets the coverage of a brand skill, a reusable command such as /on-brand built from your brand docs. Naming these parts directs Claude to read the matching sections of your docs first. Without such a list, Claude has to guess what counts as brand.